**Q: Opus 4 got retired, I know that much. So bumping to Opus 4.1 is the safe minimal upgrade on the Claude API, yes?**

That step lands on another retired model. Claude Opus 4 (also called Opus 4.0, ID `claude-opus-4-20250514`) retired on Jun 15, 2026, and Claude Opus 4.1 (`claude-opus-4-1-20250805`) retired on Aug 5, 2026. Neither is available any longer. The suggested replacement for both is Claude Opus 5.6, so set your model to `claude-opus-5-6`. These retirement dates hold for the Claude API, Claude Platform on AWS, Claude Models on Google Cloud (Anthropic managed) and Microsoft Foundry. Amazon Bedrock and Claude Models on Google Cloud (Google managed) run on schedules of their own.